`grep` finds nothing. A developer on a houseplant-care chatbot turned on tracing, piped the command into a search for "Host", and watched the trace scroll past on screen while the search came back empty.

The cause is the stream. The `ant` CLI writes its `--debug` trace of the HTTP request and response to stderr, so it isn't on standard output, and an ordinary shell pipe carries only standard output. Redirecting stderr to a file captures the trace:

```bash
ant --debug beta:agents list 2> trace.txt
grep Host trace.txt
```

In the shell, `2>` redirects stderr. For this command, which lists agents (a beta resource), the file includes the line `Host: api.anthropic.com` along with the other headers and bodies of the exchange. API keys in it are redacted.